A billing administrator at a marketing agency tries to reconcile the month's Claude charges against token totals from the team's tracing system. The traces show more tokens than the bill accounts for, and she is about to report a discrepancy.

The totals came from the Claude API's own OpenTelemetry spans, and for Messages API requests those counts can include tokens that aren't billed. One example is a refusal that happens before any output: in some refusal categories it isn't billed, yet its span still records the tokens. The API spans also keep their counts when the application cancels a request. Attributes such as `gen_ai.usage.input_tokens` and `gen_ai.usage.output_tokens` on API spans can therefore add up to more than was charged, and she shouldn't expect them to match the invoice exactly.